**Code review: counting deleted Claude Code agents from the compliance activity feed (Python)**

The submitted function takes `activities`, the `data` entries collected from `GET /v1/compliance/activities`.

```python
def count_deleted(activities):
    total = 0
    for a in activities:
        if a.get("type") == "ccr_agent_deleted":
            total += 1 + len(a.get("cascaded_agent_ids", []))
    return total
```

**Double counting.** A `ccr_agent_deleted` activity names the deleted agent in `agent_id`. If that agent was assigned to an entire Slack workspace, `cascaded_agent_ids` lists the agents of individual Slack channels that the same request also deleted. Those channel agents normally get their own events too, with `cascaded_from_agent_id` pointing at the workspace agent, so the sum counts them twice.

**Ignoring the list is no fix.** A channel agent's own event can be dated later than the parent's. Earlier deletions may have no such events, and others may lack some. Count distinct IDs across both fields:

```python
def count_deleted(activities):
    ids, capped = set(), False
    for a in activities:
        if a.get("type") == "ccr_agent_deleted":
            ids.add(a["agent_id"])
            ids.update(a.get("cascaded_agent_ids", []))
            capped = capped or a["cascaded_agent_ids_truncated"]
    return len(ids), capped
```

**Truncation.** The cascade list stops at 100 entries, and `cascaded_agent_ids_truncated` is true when the request deleted more. The revision returns that flag because the count may then be low. Events with `cascaded_from_agent_id` set need no special branch: their list is always empty and their flag is always false.

**Related cap.** Any companion code for `ccr_agent_created` faces the same limit. Its `default_source_urls`, the agent's default repository URLs reduced to scheme, host and path with no credentials or query parameters, holds at most 100 entries, and `default_source_urls_truncated` signals the overflow.